**How do I make temporary failures in a shell `spawn-runner` hook retry instead of blocking the session?**

Convert them to exit 1. In Claude Code self-hosted environments (public beta on Team and Enterprise plans), the orchestrator runs the `spawn-runner` hook to start on-demand runners; exit 1 is retryable, while 2 or higher blocks the session. Place these lines immediately under the `#!` line, ahead of anything that can fail:

```bash
set -e
PERMANENT=; permanent() { printf '%s\n' "$*" >&2; PERMANENT=1; exit 2; }
trap 'rc=$?; [ "$rc" -eq 0 ] || [ -n "${PERMANENT:-}" ] || exit 1' EXIT
```

To test it, temporarily add a nonexistent command such as `no-such-command` directly below the `trap` line, run the hook file from your shell, confirm `echo $?` prints `1`, and delete the line. Afterwards, review the hook for bare `exit 2`, a final `exec`, a second `EXIT` trap, and commands allowed to fail.